SEP-2640, the Skills Extension proposal for the Model Context Protocol (MCP), created 2026-04-23 with status Final, recommends SDK convenience wrappers in its non-normative implementation guidelines. It says SDK maintainers should offer helpers that express the underlying resource operations in skill-specific terms, where a skill is a directory of files containing at least a `SKILL.md` with workflow instructions for an agent. Every wrapper stays thin: it makes one protocol call with a fixed URI pattern. Server authors gain an ergonomic way to declare skills, and client authors gain a discoverable entry point.